To find certain past work on Claude Enterprise under customer-managed encryption keys (CMEK), search for words from its title, because words from its content won't match. A session titled "Vendor comparison" can be found by that title, while a vendor name mentioned only inside the session can't bring it up. The limit exists because this work isn't indexed. It applies to Cowork sessions in the cloud, a group that includes the cloud runs of scheduled tasks.